Maintaining an open-source library, Beatriz wants Claude Code to run her scripts and commit freely, while publishing to the remote stays her job. Bash permission rules in her settings express that split:

```json
{
  "permissions": {
    "allow": [
      "Bash(npm run *)",
      "Bash(git commit *)"
    ],
    "deny": [
      "Bash(git push *)"
    ]
  }
}
```

Each `*` stands for the part of the command that varies. With this configuration, Claude Code runs npm scripts and git commits without asking, and refuses commands that begin with `git push`.

The deny rule has a limit she needs to know about. It matches commands by how they begin, so a push written another way slips past it: `git -C . push` does not start with `git push`, and the rule doesn't match it.